A product director at a garden tools manufacturer is drafting a two-year roadmap and asks legal which patents will run out during that time. Some have no fees left to pay, so they never show up in deadline reminders.

The audit mode of the portfolio skill in Anthropic's claude-for-legal repository (ip-legal plugin), run as `/ip-legal:portfolio --audit`, lists patents expiring in the next 24 months even when no maintenance deadline applies. The skill's reasoning is that the business may want to know for product planning, continuation strategy or a licensing window. The same audit also checks for unwatched assets: registered marks that are not on the watch list kept under Brand protection in the plugin's CLAUDE.md file. It flags each as a gap, and the attorney decides whether to add the mark to the list.